A savings ceiling built on an outdated price factor misstates what a Claude API cost lever is worth. The ceiling is an upper bound on the money that a lever such as prompt caching or batch processing could recover, and the arithmetic depends on numbers that are subject to change. For that reason, the current Pricing page is checked before the calculation, and remembered or previously quoted figures are not trusted. The numbers needing this check are the pricing multipliers, including cache write rates and the batch discount.